An attempt to pull Team-plan Claude Code activity from the Claude Enterprise Analytics API has no path forward, since that API reports for Claude Enterprise organizations and no other plan has it. The Claude Code Analytics API doesn't help here, as it excludes subscription sign-ins. For an organization on the claude.ai Team plan, the workable choices are OpenTelemetry export and the Analytics dashboard in claude.ai.